A nursing instructor has a review tool that students finish quickly but seem to learn little from. She wants a concrete format that someone has tried and measured.

Jeff Rubin of Syracuse University described one in a Q&A with Anthropic. After his multiple-choice practice exam did little, he used Claude to redesign it. Students now get a term and have to type in a definition. Claude grades each response based on the actual words Rubin said during class, then tells the student what they got right and where they could be stronger. Rubin reported that on the real exam that followed, scores were 12 points higher than they had ever been in a class he has taught for a long time. His conclusion was: "The problem wasn't the tool. It was how I was using it."